Three tool names, `list_directory`, `read_file` and `execute_code`, make up the tool list for an accounting and reporting plugin in the Claude marketplace. The plugin links Claude to a Unified API so that a user can handle accounting data in a single conversation. The listing showing these three tools is the one for Entendre, at claude.com/marketplace/plugins/entendre.